etoro's 2026 roadmap, which included a mobile app rebuild and a global rebrand, would have taken years on a conventional schedule, according to Anthropic's case study. The original etoro app represented roughly 500 years of engineering work, and a rebrand at etoro's scale typically takes well over a year. Because etoro built its business on arriving early, as it did in social investing and crypto, a multi-year build would have meant arriving late to AI.